Sessions in Claude Managed Agents are blocked in several situations once Anthropic Human Review, the review of automated safety findings by approved Anthropic staff, is off for the workspace. They won't run if Claude Platform is used through a cloud provider. They won't run if the workspace isn't using Enterprise Frontier Safeguards (EFS) for the organization itself, for example when it uses EFS to offer it to customers. They also won't run if a user profile is attached to the workspace. One of these is enough to stop sessions.